**Q: Which ID belongs in `ToolUseID`?**

*Confirming a paused tool call in a Claude Managed Agents session, Go SDK. I've got a session ID, an agent ID and an event ID lying around, and I'm unsure which one identifies the call.*

Use the event's ID: specifically the `ID` of the streamed event whose `EvaluatedPermission` was `anthropic.BetaManagedAgentsAgentEvaluatedPermissionAsk`. With `current := stream.Current()`, that is `current.ID`. The session ID goes in the `Send` call itself, and the answer travels as an `OfUserToolConfirmation` event:

```go
_, err := client.Beta.Sessions.Events.Send(ctx, session.ID, anthropic.BetaSessionEventSendParams{
    Events: []anthropic.BetaManagedAgentsEventParamsUnion{{
        OfUserToolConfirmation: &anthropic.BetaManagedAgentsUserToolConfirmationEventParams{
            ToolUseID: current.ID,
            Result:    result,
        },
    }},
})
```

Here `result` holds your decision, either `anthropic.BetaManagedAgentsUserToolConfirmationEventParamsResultAllow` or `anthropic.BetaManagedAgentsUserToolConfirmationEventParamsResultDeny`. The method is the same `client.Beta.Sessions.Events.Send` that delivers user messages.